The Fyxer plugin for Claude, which searches a user's inbox and drafts replies in their voice, provides eight tools. Its marketplace listing names them in this order:

- `search_context`
- `find_recordings`
- `search_meetings`
- `get_recording`
- `get_meeting`
- `get_transcript`
- `draft_email`
- `resolve_person`

Two of the tool names begin with `search_` and three begin with `get_`.